**`/v1/messages/count_tokens` and the preserved-thinking check**

The Claude API's token-counting endpoint, `/v1/messages/count_tokens`, applies the same conversation check to replayed `thinking` blocks that `/v1/messages` does. On models with preserved thinking, such as Claude Fable 5.2 and Claude Haiku 5.5, that check confirms that the `system` prompt, `tools` and earlier messages still match what each block's `signature` recorded. The outcome follows `thinking.block_binding.prefix_mismatch_behavior`. In `error` mode the endpoint returns the same 400, with the unpublished `anthropic-thinking-prefix-mismatch` diagnosis header when that is present. In `drop_block` mode it returns 200, and the count excludes the dropped block.